**Q: Work Outlook account. What can Claude actually do with my mail and calendar?**

With a work or school account on the Microsoft 365 connector, Claude can search email threads, search email in your Archive folder, and find meeting times.

Anything that changes your mailbox or calendar works only when write actions are on for your organization. With them on, Claude can also:

* Send mail and move messages to Deleted Items
* Manage drafts, categories, mail filters, and automatic replies
* Create, update, and delete calendar events
* Send invitations to attendees

In some settings, such as **Auto**, Claude can send mail without asking you first, so set up approval of changes in Microsoft 365 beforehand if you want to confirm each one.